**Putting server data into a prompt without tool calls**

An application sometimes knows in advance which data a model like Claude needs, such as the text of a report that the user has just named. Routing that lookup through a tool call is unnecessary when the content can go straight into the prompt. The Model Context Protocol (MCP) covers this need: an MCP server publishes the data, and the application includes it in the prompt itself. Data that a server exposes in this manner is called an MCP resource.